While wiring up evals for a public library's catalog-search assistant, a developer starts precomputing a pass percentage for every combination of split (train, val, test) and tag, expecting the report to need a stored total for each filtered view.

That table can be dropped. In the hillclimb `report.html` generated by Claude Platform's eval tooling, a figure such as `% (n/N)` is never a saved number. The renderer computes every aggregate at render time from `examples[].results`, the per-case records that each hold `scores` for one repetition of one variant. Narrowing the view to the `test` split, or to cases tagged `childrens-books`, recalculates the percentage from exactly the rows left on screen, so the number and the list always agree.

The developer's job is to supply each example's `results`, along with `split` and `tags` where filtering is wanted.